Ten minutes before a lecture, a geography teacher notices that the mountain picture he planned to show on the hall's 4K screen is too small for it. The image sits in his MegaScenes library, and he has no time for a long job. The Claude marketplace listing for the Image Upscaler plugin addresses speed directly: "The larger file is generated in seconds." That timing is the listing's own claim. The plugin takes an image from a MegaScenes library and enlarges, enhances and sharpens it to 2x or 4x, and 4K screens are among its stated uses. Going by the listing, the teacher could ask Claude for a 4x version with the plugin added and have the larger file well before his students arrive.